**My search already combines vector and BM25 results. Is there anything I can do afterward to get better ordering?**

Yes, add re-ranking. Re-ranking is a post-processing technique for retrieval pipelines: it adds one step after hybrid search, which is the combination of a vector index and a BM25 index. Without it, you merge the results from the two indexes and return that merged list directly. With it, you pass the merged results through an LLM such as Claude, which reorders them intelligently for the question being asked. The hybrid search itself runs as before, and only the handling of its output changes. This extra step can significantly improve retrieval accuracy.